**Self-test: fill the blanks in a Python wake-up worker**

The program below lets a webhook wake a worker for a self-hosted Claude Managed Agents environment, using the Python SDK's `client.beta` APIs. A drain is a pass that empties the environment's work queue. Six blanks are marked A to F.

```python
environment_key = os.environ["ANTHROPIC_ENVIRONMENT_KEY"]
environment_id = os.environ["ANTHROPIC_ENVIRONMENT_ID"]
client = anthropic.AsyncAnthropic(A=environment_key)

async def handle(raw: bytes, headers: dict[str, str]) -> dict:
    event = client.beta.webhooks.unwrap(raw.decode(), headers=headers)
    if event.data.type != B:
        return {"status": "ignored"}
    C(drain())
    return {"status": "accepted"}

async def drain() -> None:
    async for work in client.beta.environments.work.poller(
        environment_id=environment_id, environment_key=environment_key,
        block_ms=D, reclaim_older_than_ms=2000, drain=E, auto_stop=False,
    ):
        await client.beta.environments.work.worker(workdir="/workspace").F(
            work_id=work.id, environment_id=environment_id,
            session_id=work.data.id, environment_key=environment_key,
            work_secret=work.secret,
        )
```

**Answers**

**A is `auth_token`.** The environment key authenticates the async client through this parameter. The same key is passed again as `environment_key=` to the poller and to the item handler, which makes three uses. The environment ID goes to those last two calls.

**B is `"session.status_run_started"`.** Every other value of `event.data.type` takes the `"ignored"` branch.

**C is `asyncio.create_task`.** Writing `await drain()` here is wrong, because a session run outlasts the webhook delivery timeout. If the web framework may garbage-collect the task, the handler should store the returned reference.

**D is `None`.** This value makes each poll non-blocking.

**E is `True`.** The `async for` loop then stops once the queue holds nothing more. The neighboring `reclaim_older_than_ms=2000` re-claims items that were leased to a dead worker.

**F is `handle_item`.** The `worker(workdir="/workspace")` call produces the worker, and `handle_item` services one item that the poller has already claimed.